Preparing slides for lab meeting, Amara needed several angles on one treated-versus-untreated comparison and wanted to track a single cytokine gene through all of them.

The gene expression viewer in Claude Science, used on a computer, offers four views of the same results. **Heatmap** displays the top genes' levels in each sample, and it works only if Amara supplied her counts. **Volcano** plots how much each gene changes against how strong the evidence is; dragging the cutoffs changes which genes pass. **Genes** is where she looks up a gene's fold change and adjusted p-value. **Pathways** shows which sets of related genes shift together. To keep her cytokine in sight while switching among these views, she searches for it, and the viewer follows that gene from view to view.